**Which forwards the app accepts**

A web team at a retailer plans to move an internal MCP server to a new hostname and leave the old address forwarding. Lukas, who maintains it, wonders whether he can leave the company's Claude Desktop on 3P configuration alone, since a forward from `/mcp` to `/mcp/` already works on newer laptops.

He can't. The server is a managed MCP server, a connector that the organization deploys to users' devices, and its entry uses `"transport": "http"`. Claude Desktop 20.10192.0 or later follows an HTTP 307 or 308 redirect from a managed server if a slash at the end of the address is all that it changes. It follows no other redirect from an `http` server, so a new hostname doesn't qualify. Versions before 20.10192.0 follow no redirect from a managed server, including the slash case.

Lukas should set the entry's `url` to the final address, trailing slash included.